**Customer link on an EFS workspace**

The customer link ties a Claude Platform workspace that uses Enterprise Frontier Safeguards (EFS) to one of your customers, through that customer's user profile. The link is permanent, so the workspace's customer can't be changed or removed. A workspace and profile that were set up for one customer must never be handed to another. If they are, the second customer's safety data is written to the first customer's bucket and key.